A new operator at a camping-gear marketplace inherits a half-page note titled "how to go back a version." It lists a few rules about agent tokens but no step-by-step procedure, and he starts downloading the older version's package to look for one.

He has the wrong package. For a self-hosted Claude Managed Agents server that uses workload authorization grants, the beta feature that gets an OAuth access token for each agent, the full rollback steps are in the documentation shipped in the archive of the release being left. That is the newer release, the one running now, not the rollback target. A 0.17 or earlier target has no grants at all.

One step comes ahead of the rollback itself: saving the API's record of each active `wag` credential, using a caller that can read every vault, such as an `admin`.